**Q: What files go in a single case folder for a Claude Code plugin eval?**

A case directory for `claude plugin eval` can hold these items:

- `prompt.md`: case and run fields in the frontmatter, the prompt in the body.
- `case.yaml` (optional): `context.*` fields, or the whole case in one file.
- `graders/<name>.md`: one grader per file, with type and options in the frontmatter and the rubric in the body.
- `mocks/` (optional): mocks that apply to this case only, in the same layout as the suite-wide mocks.
- Any fixtures, scripts, or transcripts that `case.yaml` references.

Either `prompt.md` or `case.yaml` makes the directory a case, and the case must have at least one grader or it fails to load.